The **Compliance API** toggle at `platform.claude.com/data-controls/compliance` is how a standalone Claude Console organization on the Claude API enables the Compliance API. An organization admin turns it on, and the change applies immediately. The next step is to create a new Admin API key, which gives access to the Activity Feed.